When a deck has to follow an existing template, Anthropic offers a way to have Claude build the slides in that template directly inside PowerPoint. A user can also select something in the deck and have Claude edit that selection, or ask for charts and diagrams, which Claude produces as native ones. These abilities belong to Claude for PowerPoint, which sits alongside the Excel, Word, and Outlook apps in Claude for Microsoft 365.